The OIDC JWT in `ANTHROPIC_IDENTITY_TOKEN` lets the MCP tunnel setup component authenticate through Workload Identity Federation on a Docker Compose host for Claude Platform (research preview). The JWT from installation can't be used for a later tunnel token rotation, since it will have expired by then. Mint a replacement following the Workload Identity Federation provider guide for your environment and export it before re-running setup. Because authentication is federated, the setup component has no API token for you to revoke.

```bash
export ANTHROPIC_IDENTITY_TOKEN=...
docker compose run --rm setup
```